**Order of steps in the Unity Session Join Pattern**

The Unity Session Join Pattern, a C# example in the Zoom plugin for Claude (repository anthropics/knowledge-work-plugins), joins a Zoom Video SDK session in a set sequence. It first awaits a token, then initializes the SDK, subscribes a handler to the `OnSessionJoin` event, and calls `JoinSession` with the session name, user name and token. Audio and video start last.

```csharp
var token = await tokenClient.FetchVideoToken(sessionName, userName);

zoomSdk.Initialize(initParams);
zoomSdk.OnSessionJoin += HandleSessionJoin;

zoomSdk.JoinSession(sessionName, userName, token);

zoomSdk.GetAudioHelper().StartAudio();
zoomSdk.GetVideoHelper().StartVideo();
```